By the time an async tools loop on the Claude Messages API runs the tools from a new response, it holds things that exist only in local variables: that response, and the final results just gathered from slow background calls. Letting a tool's exception escape would discard both. The same holds for bailing out over an absent input or an unrecognized tool name. In Python, catch the problem and answer the call with `"status": "failed"`:

```python
try:
    # first_result is your function that runs or starts the tool
    result = first_result(call.name, call.id, call.input)
except Exception as error:
    result = {"type": "tool_result", "tool_use_id": call.id,
              "content": f"{type(error).__name__}: {error}", "status": "failed"}
```